**So I built a little dropdown that lists our organization's Claude roles, and since the version bump every option is blank. It reads `name` off each role. What did I miss?**

The field it reads is gone. In Claude API version `2026-10-21`, the Admin API's RBAC (role-based access control) roles stopped returning `name`. The replacement is `display_name`, so point the dropdown's label at that field.

The change came with the API version, which is the date carried in the `anthropic-version` request header. That explains the timing: once your requests began sending `anthropic-version: 2026-10-21`, the roles came back without `name`. Search the rest of your code for other places that read `name` from a role, and switch those to `display_name` as well.